The single agent loop kit's skill loaders and scripts were changed after both of its real-model runs, and the README says these changes were checked offline only. The skill loaders refuse two skills with one name, and they refuse a skill that links out of the folder. The scripts escape names from their input before printing them. `compare.py`, the script that puts two eval runs side by side, stops on a grade that is not a number.